**Q: Before I open the gateway from the Claude Agent SDK Kubernetes hosting cookbook to outside traffic on a real cluster, what credentials do I need to sort out?**

Two kinds matter. Your nodes need pull credentials for the image registry, which can come from `imagePullSecrets` or IRSA/Workload Identity, unless you use a public registry. Callers also need real authentication. `GATEWAY_TENANTS`, the static map of bearer tokens to tenants, is only a stand-in for real credentials. The cookbook says to put your identity provider (IdP) or API gateway, with TLS and auth, in front of the gateway before exposing it publicly.